**Q: What changes when my MCP App runs full screen on a phone?**

On mobile, a full screen MCP App in Claude covers the entire screen, and Claude's chat input and navigation bar are drawn on top of it. Anything critical therefore has to sit within the safe area, the region those overlays don't obscure. Users can't interact with what's rendered outside it. The inset sizes come as pixel values in `hostContext.safeAreaInsets`.

Two more layout points apply. Use the full width of the viewport, and support landscape as well as portrait orientation where that makes sense for your content.